A clinical operations lead supplied her company's own protocol layout early in a project and now wants to confirm which layout the final sections will follow.

In the clinical-trial-protocol skill from Anthropic's life-sciences repository, the answer is recorded in `waypoints/intervention_metadata.json`. Two fields matter. The `protocol_template` field holds the path to the protocol template, which is either `assets/[name].md` or a user-provided path. The `template_source` field is either `"directory"` or `"user_provided"`.

The file that Claude reads is the one at the path in `protocol_template`, so that is the field she should check. The `template_source` value is for logging and debugging only. In her case, `protocol_template` should hold the path that she provided, and `template_source` should read `"user_provided"`.